A lookalike seed for prospecting and a re-engagement list are two uses for accounts that come out of an attribution analysis. Accounts that opened opportunities after the Job Change play can seed a search for similar companies. For re-engagement, the list holds accounts that the team put into sales sequences but that never opened an opportunity. Both appear as examples of lists worth saving as a segment in Step 6 of roi-attribution, the skill in Common Room's partner-built plugin (in Anthropic's knowledge-work-plugins repository) that links rep activity to Salesforce outcomes.